**Q: Specifics, please. What did AI spot on TAMKO's Columbus line that the engineers had missed?**

CEO David Humphreys gave Anthropic two examples from TAMKO Building Products' polyester mat line in Columbus, Kansas, where a broken filament forces a stop and restart. First, TAMKO had been watching extrusion pressure in the line, and AI showed that pressure was really an analog for polyester characteristics and other key factors.

The second finding came later, in the year of the interview. According to Humphreys, Claude found that a pump TAMKO already owned could act as a real-time gauge of polyester viscosity. That reading gives the plant about an hour of warning before a filament break.